Full conversations, run either through an eval or captured by the application's own timers, are the unit of measurement for one Claude API latency lever. The reason is chaining: every follow-up call requires the previous response's ID before it can be sent. That lever is the message thread, which lets each call after the first, called a continue, leave out the history already uploaded.